HTTP status 400 and HTTP status 403 divide the documented reasons a member cannot be signed out on the Claude platform. Status 400 accompanies `cannot_sign_out_primary_owner` and `cannot_sign_out_self`. Status 403 accompanies `cannot_sign_out_managed_member`, `cannot_sign_out_membership_admin`, `cannot_sign_out_owner` and `cannot_sign_out_privileged_member`. Together these are the six sign-out error codes of the beta organization Users API.